**Is it fine to paste my Claude API key straight into a cookbook notebook while I'm testing?**

No. In the anthropics/claude-cookbooks repository the key belongs in an environment file, and notebooks read it from an environment variable. Copy the example file and then edit the copy to add your Claude API key:

```bash
cp .env.example .env
# Edit .env and add your Claude API key
```

Inside the notebook, follow the pattern from the Claude Cookbooks best practices and pull the value from the environment:

```python
import os
api_key = os.environ.get("ANTHROPIC_API_KEY")
```

The notebook then contains only the variable name `ANTHROPIC_API_KEY`, while the key itself lives in `.env`.